For three rounds running, a developer has added more guidance about time zones to the prompt of a Claude-powered scheduling bot. The eval cases for that feature score the same each time, and he is drafting a fourth paragraph.

Hill-climbing means repeatedly changing an app and rerunning a fixed eval, and a feature that has not moved in three rounds calls for diagnosis before any further content. The question is where the failure lives. It may be the grader's, meaning the part that scores the answers. It may be the harness's, meaning the code that runs the cases. It may also be structural.

Piling on text without asking this question is grinding at a wall. He sets the fourth paragraph aside, goes back to the failing train cases, and works out which of those three causes applies before deciding whether more time-zone guidance makes sense.